The strategy director at a regional grocery chain keeps learning about rivals' plans on the day they are announced. She would like to notice the early hints and have time to prepare a response.

Bigdata.com, listed in the Claude marketplace, presents competitor tracking as one of its uses. Its listing says that users can "Track competitors across news, filings and sentiment while the signal is still forming," under the phrase "Know their move before the press release." The approach rests on following three kinds of material together: news coverage, company filings and sentiment signals. The director would add Bigdata.com to Claude and follow her rivals across those three. The promise of early warning is the listing's own claim about Bigdata.com.